**Optional dependencies must be allowed for Claude Code's npm install**

A package manager has to permit optional dependencies to install Claude Code from npm, since the native executable arrives as one. The supported targets cover x64 and ARM64 in four families: `darwin-x64` and `darwin-arm64`, `linux-x64` and `linux-arm64`, `linux-x64-musl` and `linux-arm64-musl`, and `win32-x64` and `win32-arm64`. This list and the optional-dependency requirement belong to the `@anthropic-ai/claude-code` package. Claude Code's troubleshooting guidance covers a binary that is missing after install.